**Two engineers split the work for ZDR on Amazon Bedrock**

Priya owns the application and Marco owns the AWS accounts. Their company plans to offer zero data retention (ZDR) on Claude models to eligible end customers.

**Priya:** Our admin hasn't accepted the ZDR terms yet. Am I blocked on user profiles?

**Marco:** No. You can create profiles for end customers and send their IDs without the terms.

**Priya:** Where does the ID go on Amazon Bedrock?

**Marco:** In the request body. When eligible customers move to the ZDR account, each request needs the ID that belongs to that customer.

**Priya:** And your part is a single switch?

**Marco:** It's one per endpoint, repeated in each AWS region we use. For `bedrock-runtime` I use the AWS CLI. The first command shows the current mode, which I save, and the second changes it:

```bash
aws bedrock get-account-data-retention --region us-east-1
aws bedrock put-account-data-retention --mode none --region us-east-1
```

For `bedrock-mantle` I send the request that AWS's data retention guide lists as "Set account-wide data retention in a specific Region", with the mode `none`, and I change any project that has its own mode.

**Priya:** Could you run it everywhere today to save time?

**Marco:** I can't. It belongs only in accounts that have ZDR. Every model that the `bedrock-mantle` check finds must have `none` in `allowed_modes` beforehand. An account or project serving Claude Fable keeps its mode, since `none` can block that model, and one set up for Enterprise Frontier Safeguards means asking our Anthropic account team first.